`TextDelta`, `InputJSONDelta` and `CitationsDelta` are three of the content block delta objects in the Claude Messages API. `TextDelta` has type `"text_delta"` and a string field `text`. `InputJSONDelta` has type `"input_json_delta"` and a string field `partial_json`. `CitationsDelta` has type `"citations_delta"` and a field named `citation`. A `TextDelta` looks like this:

```json
{"type": "text_delta", "text": "Hello"}
```